After adding a package of inspection-report skills for her parks department, Lena opens a ticket with the desktop team asking them to schedule a rollout to two hundred laptops. She also hunts through the admin portal for a "send to devices" button.

Neither step is needed with Claude for Government. Claude Desktop syncs the organization's plugin list by itself when it starts and periodically while it runs, so administrators do not need to push anything to members.

Lena's part happens on the **Plugins** card under **Settings > Config**, where a plugin that she adds is saved at once. What members see depends on the install behavior that she chose. With **Auto-install**, the plugin is installed on every member's Claude Desktop without their doing anything. With **Members choose**, it is offered to members, who install it themselves from their organization's plugins in Claude Desktop.